The sandboxed Bash tool built into Claude Code can run inside a container or a virtual machine (VM), because isolation approaches can be layered. In that arrangement the tool adds OS-level command restrictions on top of the outer environment boundary. The container or VM encloses the whole Claude Code process, including file tools, MCP servers, and hooks, while the sandboxed Bash tool constrains only shell commands.